A builder call in Java and a constructor call in C# and PHP are how those SDKs offer Claude the client-executed bash tool of the Claude API. PHP writes `tools: [new \Anthropic\Messages\ToolBash20250124()]`. C# sets `Tools = [new ToolBash20250124()]`, taking the class from `Anthropic.Models.Messages`. Java adds `.addTool(ToolBash20250124.builder().build())`, with the class coming from `com.anthropic.models.messages`. The namespaces and syntax differ, but all three languages share one class name, `ToolBash20250124`, matching the tool type `bash_20250124`.